A freelance game programmer works partly in a terminal, partly in a desktop window and partly in an editor. He wants to know where a connected server can supply skills to his coding assistant, and which version he needs.

The feature is Skills over MCP, which lets an MCP server deliver its own skills alongside its tools. It is in beta in Claude and in Claude Code v2.1.331 or later. Within Claude Code, it works in the terminal and in the Desktop app's Code tab. As of Anthropic's announcement on November 24, 2026, it was also rolling out in the VS Code extension. His first step is to confirm that Claude Code is at v2.1.331 or newer, since the beta starts at that version.